**Q: My `except` block for slow Claude responses catches the wrong thing, I think. What's the SDK's name for a timeout error in Python, and should my handler resend?**

The exception is `anthropic.APITimeoutError`. The Anthropic Python SDK raises it when a request times out.

```python
import anthropic

client = anthropic.Anthropic(timeout=20.0)

try:
    client.messages.create(
        model="claude-opus-5-6",
        max_tokens=1024,
        messages=[{"role": "user", "content": "Hello"}],
    )
except anthropic.APITimeoutError:
    print("Request timed out")
```

Before adding a resend, remember that the SDK already retries timeouts as governed by `max_retries`, which defaults to 2. A resend in your handler would come on top of those attempts. To get more attempts, raise `max_retries` on the client or with `with_options()`. To own the retry logic yourself, set `max_retries=0`.